**Does an Azure-hosted deployment get fast mode?**

For deployments hosted on Azure, the answer became yes on October 15, 2026, as long as the model is Claude Opus 5.5. A developer checking whether the announcement covers their setup should confirm two things: the model version is Claude Opus 5.5, and the deployment's hosting is Azure. The platform where this combination became available is Claude in Microsoft Foundry.